"The Monza circuit at dusk" combines a place with a mood, and that is the kind of description said to produce an interactive 3D scene, in this case one whose camera orbits the track. The claim appears under the heading "An immersive 3D map" in the Claude marketplace listing for the Mapbox connector, which gives Claude access to live Mapbox data.